**Can we let a team lead run Claude's setup for their own Slack channel without making them an Owner?**

On the Enterprise plan, yes: name them a channel manager for that channel in Claude Tag. Two kinds of people can do the naming. An Owner can, and so can a Claude Tag admin, but only if that admin's role also sets **Identity & Access** to **Can manage**. Holding the Claude Tag admin permission without that setting isn't enough.

Once named, the channel manager works from the channel's Configure page on claude.ai, where they set the channel's default model, its repositories, its connections, and its plugins.